Dmitri is building a Ruby tool that has Claude click through web pages and desktop apps, and he also wants to compare several newer models. His Gemfile pins an old release of the Anthropic Ruby SDK, and he needs to know which version to move to.

Version 1.77.0, released on 2026-10-07, added the model `claude-haiku-5-5` along with typed tool calls for the computer and browser toolsets. That release or a later one covers his automation work and gives him `claude-haiku-5-5` to try.

The other two models on his list came later. Version 2.7.0, released on 2026-11-09, added `claude-fable-5-2` and `claude-mythos-5-2`. To have all three models plus the typed computer and browser tool calls, Dmitri should upgrade to 2.7.0 or later, keeping in mind that 2.0.0 introduced a breaking change with API version 2026-10-21.